**An alert saying a Claude credential did something odd doesn't tell me much. Is there a tool that ties it to what happened on the host?**

Sysdig's integration with the Claude Compliance API is built for that gap. It detects suspicious Claude credential activity, then correlates it with runtime and security events on the same machine. An API alert that would otherwise stand alone becomes clear evidence of misuse, and the security team can respond to a real threat with the full context in view.

The Claude Compliance API is the interface through which security platforms monitor Claude activity, and it is offered to Claude Enterprise plans and Claude Platform customers. Sysdig provides a setup guide for the connection.